**One countdown for an overnight job**

An agent on Claude Platform works through a job overnight, making many requests with no person watching. A per-response limit says nothing about the total, and the model cannot see it. What the job needs is a single pool of tokens that all its requests draw from and that the model can watch shrink. That feature is the task budget. An allowance cut too close carries a risk, because the model can respond by quitting ahead of completion or narrowing the task.